**Design note: less data leaving Claude Code as of 2.1.359**

A group of changes in Claude Code 2.1.359, dated January 5, 2027, reduced what the tool reads or sends for analytics and diagnostics. Each had its own condition.

*Requests to Anthropic's API.* When `DISABLE_TELEMETRY`, `DO_NOT_TRACK` or `CLAUDE_CODE_DISABLE_NONESSENTIAL_TRAFFIC` is set, requests omit tool run times and other analytics-only details. Any one of the three variables has this effect.

*Usage data.* Claude Code stopped opening files such as `.npmrc` and `.envrc` for this purpose. It had read them to learn whether a repository uses a private package registry or a secrets manager.

*Feature flags in GitHub Actions.* Flags began loading without the repository's name or the name of whoever started the run, because no flag uses either one.

*OpenTelemetry export.* Most sessions on a Free, Pro or Max plan no longer export data to a collector (the endpoint that receives OpenTelemetry data) if only server-managed settings name it.

*OpenTelemetry API errors.* Text that an error quotes from the conversation is left out, unless your settings record prompts, replies and tool content.

*Heap snapshots.* `/heapdump` stopped including message text. The snapshot can still reflect your data, since it keeps sizes and the names of classes, functions and properties, and those can come from your data. `/heapdump --with-text` keeps the message text.